**Q: How can I tell from Terraform whether a memory store has been archived, and when it was created?**

Read two attributes on the store's object in the `items` list of the `anthropic_beta_memory_stores` data source, part of the Anthropic Terraform provider (public beta). `archived_at` is a String giving the time the store was archived, in RFC 3339 format, or `null` if the store hasn't been archived. `created_at` is a String giving the time the store was created, also in RFC 3339. Archived stores are excluded from the results by default, so a non-null `archived_at` appears only when you ask for them:

```hcl
data "anthropic_beta_memory_stores" "everything" {
  include_archived = true
}
```